Response Expectations, a part of the Claude Cookbooks issue guidelines, tells contributors how each kind of submission is handled. The maintainers aim to triage bug reports within a few days. They review proposals periodically, and complex proposals may take longer. People with questions are advised to consider Discord for faster community responses, and the review process for pull requests (PRs) is described in CONTRIBUTING.md.